The dcf-model skill in the model-builder plugin of Anthropic's financial-services repository includes a historical analysis step spanning 3-5 years. Claude documents revenue growth trends, calculating the compound annual growth rate (CAGR) and identifying drivers, and tracks gross, EBIT and free cash flow (FCF) margins. Capital intensity is measured as depreciation and amortization (D&A) and capital expenditure (CapEx) as a percentage of revenue. Working capital efficiency is the change in net working capital (NWC) as a percentage of revenue growth. Trends in ROIC and ROE cover returns, and summary tables present last-twelve-months (LTM) metrics.